`/video_management/channels/{channelId}` addresses a single channel in the Zoom Video Management API, with `{channelId}` standing for that channel's identifier. The Zoom plugin for Claude lists three methods on it: GET reads the channel's details, PATCH updates it and DELETE deletes it. Channel actions use PATCH on a separate `/actions` subpath.

```
GET    /video_management/channels/{channelId}           getChannelDetail
PATCH  /video_management/channels/{channelId}           UpdateVideoChannel
DELETE /video_management/channels/{channelId}           DeleteChannel
PATCH  /video_management/channels/{channelId}/actions   channelActions
```